**How can my alerting tell whether a workspace's spend limit was hit or the one we set for the whole org? Both come back from the Claude API as 400s.**

Compare the start of the error message. Both responses are HTTP 400 with error type `invalid_request_error`, but a spend limit you set for the organization produces a message that begins:

```text
You have reached your specified API usage limits
```

A workspace limit produces one that begins:

```text
You have reached your specified workspace API usage limits
```

The added word "workspace" is the difference. Either message also states when access resumes. Claude Code requests over the Claude Code workspace's limit can instead get a 429 with a `retry-after` header, so handle that case too.